Broader enterprise adoption of the Model Context Protocol (MCP), and the value that comes with it, depends on closing the gaps that enterprises hit in deployment. For that reason, a description of the pain point alone does not fully capture a requirement: the enterprise opportunity behind it is written down as well. The community group that follows this practice for every requirement it collects is the MCP Enterprise Interest Group (Enterprise IG).